When cloud credentials fail to load, Claude Code can run a hook if its matcher is `cloud_credential_error`. That error type needs Claude Code v2.1.267 or later, and Azure credentials need v2.1.317 or later. Other error types can be targeted the same way, among them `server_error`, `model_not_found`, `max_output_tokens`, `invalid_request`, `billing_error`, `account_on_hold`, `oauth_org_not_allowed`, `authentication_failed`, `rate_limit`, and `unknown`. All of them are matcher values for the `StopFailure` event.

```json
{
  "hooks": {
    "StopFailure": [
      {
        "matcher": "cloud_credential_error",
        "hooks": [
          { "type": "command", "command": "/path/to/credential-alert.sh" }
        ]
      }
    ]
  }
}
```